"Delete the raw footage once the backup is confirmed," reads the instruction that a wedding-film studio sends its storage agent. The confirmation comes from a backup tool that has, on occasion, reported success after a failed copy.

This setup needs care under the `auto` permission policy in Claude Managed Agents (beta, header `managed-agents-2026-04-01`), where the server evaluates each call before it runs. A tool result never counts as your intent. However, when a `user.message` event sets a condition for a call, a tool result can serve as evidence that the condition has been met. A false "backup complete" result can therefore lead the server to allow the deletion, with no person reviewing it and effects that might not be reversible.

The studio should give the deleting tool a `configs` entry with `"permission_policy": {"type": "always_ask"}`, so the call waits while someone checks the backup.